# Code review: a CI script for a Claude Code plugin

The submitted script tidies plugin dependencies and then runs the plugin's eval cases with `claude plugin eval`, which needs Claude Code v2.1.269 or later.

```bash
claude plugin prune
claude plugin eval --json ./formatter
```

**Line 1 removes nothing without a terminal.** When stdin or stdout isn't a TTY, `prune` needs `-y`; otherwise it lists the orphaned dependencies, prints a `Not a TTY` hint, and stops. It also defaults to `user` scope, so state `--scope project` if that is the intent (`local` is the third value).

**Line 2 misplaces the target.** `./formatter` after `--json` can be read as the JSON output path. The target belongs before `--json`, `--tag`, `--allow-tools`, and `--disallow-tools`.

**The trust prompt is not handled.** `--trust-plugin` skips the first-run trust prompt for CI and is off by default. `--scaffold`, which runs each case's `scaffold_script`, is also off, and `--mocks` for MCP servers stays at `record` unless set to `off`.

**No limits are set.** `--threshold` defaults to `1.0`, so any case scoring below that exits 1. Spend is unlimited unless `--max-cost-usd` is given; on reaching it the command stops before the next run, exits 2, and reports partial results.

```bash
claude plugin prune --scope project -y
claude plugin eval ./formatter --trust-plugin --threshold 0.8 \
  --max-cost-usd 5 --json results.json
```

The pipeline should distinguish the eval exit codes. `0` means every case met the threshold and nothing else failed. `1` covers a failing case, a load error, an untrusted plugin directory, a run that ended on an API error, or another failure. `2` is a partial run, `130` an interruption, and `143` a termination.